Picking too small a token allowance for a Claude model can go wrong in two ways: the Claude API rejects values below the documented floor, and very tight values can lead to behavior resembling refusal. A sounder starting point comes from data. Run the workload unbudgeted, find the token spend at the 99th percentile per task, and adjust up or down from there by testing. This is how to size a task budget, the beta pacing control that is not available on every current model.